When you suspect that a Claude model with preserved thinking, such as Claude Fable 5.1, is losing replayed thinking blocks because your code rewrote earlier turns, begin by comparing each request with the one before it. That comparison needs nothing from the response, and it is the job of the `prefix_diff.py` script. Then check the result against what the Claude API reports. Trust `input_transformations` first (it needs the beta header `thinking-binding-controls-2026-08-01`), the diagnosis header `anthropic-thinking-prefix-mismatch` second, and the message of the 400 in `error` mode third.